The label **Account managed by AWS** in the Claude Console sidebar decides which encryption key procedure applies. Organizations that see it use the setup written for CMEK on Claude Platform on AWS. Those without the label make a key in AWS KMS, let Anthropic use it by way of the key policy, and then bring it into Claude Platform or Claude Enterprise. That sequence is the standard setup for customer-managed encryption keys (CMEK) with AWS KMS.